**Q: I installed Claude Code with Homebrew a while ago. It keeps itself current in the background, right?**

It does not. Background auto-updates come with the native install of Claude Code; Homebrew installations do not auto-update. The Homebrew install command is:

```bash
brew install --cask claude-code
```

To get the latest features and security fixes, run the upgrade yourself. Homebrew offers two Claude Code casks (its installable packages), and the upgrade command has to name the one you installed. For the `claude-code` cask:

```bash
brew upgrade claude-code
```

For the `claude-code@latest` cask:

```bash
brew upgrade claude-code@latest
```

Until you run the matching command, your Homebrew copy of Claude Code stays on the version it already has.